**`ImageTransformationsParam` (Claude Messages API)**

`ImageTransformationsParam` is an object in the Claude Messages API that configures the transformations the server applies to an image before the model observes it. Each key names a condition for which the server transforms images, and the key's value selects the transformation that is applied. Keys that are omitted keep their default behavior. Sending an empty object is equivalent to omitting the field:

```json
{}
```